**Questions about turn-scoped system messages in the Claude API (beta)**

**What makes a message turn-scoped?**
Two fields do. The entry sits in the `messages` array with `role: "system"`, and it sets `clear_at: "next_user_message"`. The feature is in beta and needs the header `mid-conversation-system-clear-at-2026-08-21`.

```python
messages.append(
    {"role": "system", "content": BATCH_NUDGE, "clear_at": "next_user_message"}
)
```

In this Python line, `BATCH_NUDGE` holds a reminder that asks Claude Fable 5.1 to group independent tool calls: "First privately list what you need next; then request every item that doesn't depend on another's result in this one response."

**When does a Claude Fable 5.1 agent loop add that reminder?**
It adds one every time tool results go back to the model. The user message carrying the results comes first, and the system entry comes right after it.

**After twenty turns, does the model read twenty reminders?**
No. As soon as a later user message exists, the API clears the earlier copies, and the model reads only the most recent one.

**Do the nineteen old copies add to the bill?**
They cost no input tokens. They are still present in the array, but the model doesn't see a cleared copy.

**Is it safe to remove them to keep the array tidy?**
It isn't. Removing or rewording an old copy counts as an edit to earlier turns, and that edit invalidates the thinking blocks that came after it. Add a fresh copy each turn and leave the previous ones exactly as they were sent.